Andre, a build engineer, exported `API_TIMEOUT_MS` with a new number for a quick experiment and launched Claude Code. He later remembers that `~/.claude/settings.json` has the same name under its `env` key, and he asks which number the session used.

In most sessions it is the one from the settings file. Claude Code writes every `env` entry into its process environment, and that write replaces whatever was inherited from the shell. With the file below in place, his exported number is normally overwritten by `1200000`:

```json
{
  "env": {
    "API_TIMEOUT_MS": "1200000"
  }
}
```

The rule has exceptions: certain sessions hold on to the inherited shell value, and a handful of variables get special handling. For his experiment, Andre edits the number in the file, which a running session applies on save.